The logout call in a command-line journaling tool fails with `unauthorized_client`. The tool logs people in through signing in with Claude, a Beta Service whose behavior can change, and it is a public client, meaning that it sends no client assertion. Its developer filled in the revocation request with a `user_profile_id` field.

A sign-in has no user profile, and its token response contains no `connection_id`, so neither value can name what to revoke. A revocation request for a sign-in must send `token`. A public client sends only two parameters:

```
client_id=<your client ID>
token=<the token to revoke>
```

The revocation endpoint returns `unauthorized_client` when a public client sends `connection_id` or `user_profile_id`. Removing that field and sending `token` fixes the tool's logout.